**Q: When I save Claude Fable 5.2 replies, I keep only the text and re-sort the blocks for display. Can I send that cleaned-up version back as history?**

No. Keep the original for the API and use the cleaned copy only for display. Claude Fable 5.2 and Claude Mythos 5.2 requests go through a prefix check, which tests whether anything before a thinking block changed after the model produced it. A failure returns a 400 error.

Code that builds its own requests stays unaffected only under these rules:

- Each assistant turn goes back exactly as the API returned it: every block, in the same order.
- `messages` only grows. No earlier message is changed, reordered or removed.
- `system` and `tools` stay the same for the whole conversation.

Stripping and re-sorting blocks violates the first rule.